At a consultancy, Sofia wrote a loop that walks through every client workspace in the firm's Anthropic organization and removes a departing automation's identity from each. Most calls return 200, but the workspaces of finished projects, archived last year, answer with 400.

That is expected of the Claude API endpoint she is calling, Delete Service Account Workspace Member (`DELETE /v1/organizations/workspaces/{workspace_id}/service_accounts/{service_account_id}`). When the target workspace is archived, the endpoint returns 400.

The failure does not mean that the service account had already been removed; removal is idempotent, and a membership that is already gone yields 200. Sofia changes her loop to skip archived workspaces and keeps sending the DELETE, with her `org:admin`-scoped OAuth access token, to the others.